# Does Anthropic train on code from Claude Code?

For a developer using Claude Code at an organization, the answer is no unless that organization has opted in. Opting in means choosing to provide data for model improvement, and the Development Partner Program is one example of how that happens. Separately, Anthropic may use anything submitted through `/feedback` to improve its products and services. The no-training commitment covers both code and conversations, and it applies under the organization's Team/Enterprise terms.